`strictMcpConfig` is a boolean option in the TypeScript Agent SDK with a default of `false`. Set to `true`, it makes the session use the MCP (Model Context Protocol) servers passed in the `mcpServers` option and ignore four other places servers can come from: the project's `.mcp.json`, user settings, MCP servers provided by plugins, and claude.ai connectors.

```typescript
import { query } from "@anthropic-ai/claude-agent-sdk";

const result = query({
  prompt: "Check the workspace",
  options: {
    mcpServers: { workspace: workspaceServerConfig },
    strictMcpConfig: true,
  },
});
```